Model version mattered for anyone wanting REPL state persistence in the Claude API code execution tool. On June 18, 2026, the eligible models were Claude Sonnet 4.5 and newer, Claude Opus 4.5 and newer, Claude Fable 5 and Claude Mythos 5. Seven SDK languages added support that day: C#, PHP, Ruby, Java, Go, TypeScript and Python. The tool version carrying the capability was `code_execution_20260120`.